Commands in the Code Modernization plugin for Claude Code never commit to the user's repository. The plugin writes its output to `analysis/` and `modernized/`, and committing those two folders is left to the user. An uplift, one of the plugin's ways of building the modernized code, produces a working copy that gets its own local history, which gives reviewers a diff they can read.